**We use Claude on Google Cloud's Agent Platform. Is there a Claude API call that shows which encryption keys and buckets our Google Cloud project has, region by region?**

Get Google-Managed Project Data Controls does that. It is one of the Claude API's beta Organization endpoints, and it identifies the Google Cloud project by the project number in the path:

```
GET /v1/organizations/providers/google/projects/{project_number}/data_controls
```

The call gets the project's encryption keys and storage buckets for Claude on Google Cloud's Agent Platform, along with the status of each region. A `POST` to the same path is a different endpoint, Update Google-Managed Project Data Controls, which turns a control on or off or changes the key or bucket set for a region.